Getting a feature implemented on the first attempt means fewer iterations between an idea and its realization. A success rate of 73% on that measure is what Anthropic's case study reports for Lazy AI, a prompt-driven web app platform. The platform reached this first-attempt feature implementation rate once it had integrated Claude 3.5 Sonnet for its coding tasks.